**I want to strip `Authorization` on our self-hosted Agent Proxy so programs in Claude Code sessions can't use their own logins. Won't that break the credentials we've saved too?**

Saved credentials keep working. With `Authorization` stripped, the proxy removes the session's header on every request it decrypts, but a saved credential that sets `Authorization` is still added to the request. The removal covers decrypted requests, so it doesn't describe an Anthropic API connection that the proxy passes through without decrypting.

There is one requirement to plan for: once you strip `Authorization`, your runners need to register directly. A runner is the pod, VM, or container that registers with Anthropic, takes a session, and checks out its repository.